**Questions and answers: getting to a first Claude Code routine**

*Which command creates a routine in Claude Code?*

The command is `/schedule`. Anthropic's Code with Claude session on proactive agent workflows ends its abstract by telling attendees that they will leave "one /schedule command away" from their first routine.

```
/schedule
```

*What has to be decided when building one?*

Three things, according to the same abstract: the trigger, the context, and the steering. It describes these as the decisions "behind any routine," so the list is offered as general to routines and is not tied to the single example shown in the session.

*Does the session show a complete example?*

Its abstract promises one. Attendees are told they will watch a routine being built end to end, alongside learning the trigger, context, and steering decisions.

*What result is a routine meant to produce?*

The abstract illustrates this with a developer's codebase. With routines, it says, Claude Code becomes a proactive teammate: it reads the developer's repo (their code repository) and opens a pull request, which is a set of proposed changes put up for review. All of this happens before the developer has opened their laptop.

*Whose description is this?*

The wording comes from the abstract that Anthropic published on claude.com for the Code with Claude session. The "proactive teammate" phrase, the three decisions, and the pointer to `/schedule` are all claims made there.